**The stock ticker bot that went back to one at a time**

Early on, a market-summary bot on the Claude API would ask for prices on several tickers in one response. After a refactor of the code that returns results, it seems to request them singly, and summaries take longer.

The behavior involved is Parallel Tool Use: one Claude API response can contain several tool calls at once. These parallel calls keep working only if the results sent back follow the result-formatting rules. Because the refactor touched the way results are returned, that code is the first thing to compare against the rules. Parallel Tool Use also has execution semantics for multiple calls in one response, which the handler should respect.

The opposite choice exists too. Parallel tool calls can be turned off, which suits a part of the product where the developer wants no more than one call to handle at once.